Claude Tag, the Slack-based AI agent adopted by the online car retailer Carvana, took over access-control work that the company would otherwise have done itself, according to Alex Devkar, Carvana's SVP of Engineering and Analytics. He said in Anthropic's case study: "Claude Tag gives us the flexibility to provide teams with access to the data they need while maintaining appropriate controls. Previously, we would have had to build and maintain those protections ourselves."